# How to connect Claude Code to Linear and request a first productivity report

The Claude Code ROI guide (`claude_code_roi_full.md`, written by Kashyap Coimbatore Murali and kept in the GitHub repository anthropics/claude-code-monitoring-guide) includes a recipe for automated reporting. The idea is to ask Claude for a report that joins Claude Code telemetry, meaning usage and cost data, with project management metrics from Linear. The link to Linear runs through an MCP (Model Context Protocol) server, and Claude Code supports MCP out of the box.

**Step 1. Register the server.** Run the command that the guide gives for adding Linear:

```bash
claude mcp add linear -s user -- npx -y mcp-remote https://mcp.linear.app/sse
```

**Step 2. Check the result.** The guide verifies that the server is working with:

```bash
claude mcp list
```

**Step 3. Restart Claude Code.** The restart is what activates the integration.

**Step 4. Ask for the report.** The guide's simplified example passes a prompt to `claude -p`. It tells Claude to use the Linear MCP to analyze the last sprint's velocity, supplies Claude Code metrics as a JSON object inside the prompt, and asks for visualizations:

```bash
claude -p "Using the Linear MCP, analyze our team's velocity for the last sprint and combine with these Claude Code metrics:

{
  \"claude_code_sessions\": 42,
  \"total_cost\": 103.45,
  \"avg_session_duration\": \"28.5 minutes\",
  \"tool_acceptance_rates\": {\"Edit\": 0.81, \"MultiEdit\": 0.92}
}

Generate a comprehensive productivity report with visualizations."
```

The four fields are the session count, the total cost, the average session duration and the acceptance rates for the Edit and MultiEdit tools. The numbers shown are the guide's example values. The quotation marks inside the JSON are escaped with backslashes because the whole prompt sits in one double-quoted shell string.